A developer is adding sourced answers to an internal wiki bot for a logistics firm. Before adopting any platform capability, the team fills in a one-line fact sheet, and one column asks about zero data retention status. He currently concatenates wiki text into a plain prompt and wants to know what to write if he switches to the built-in way of passing retrieved passages.

That built-in way is search results on Claude Platform: `search_result` content blocks carrying a `source`, a `title` and text, which Claude can cite. The feature's zero data retention (ZDR) status is eligible, with one qualifier that belongs on the sheet: restrictions apply to Covered Models. Model availability is a separate matter, as search results work on every Claude model. He should therefore check whether his chosen model is a Covered Model. The applicable endpoint is `/v1/messages` with a `search_results` source.